The Claude Code 2.1.312 changelog lists two additions for cloud sessions. The model picker gained an effort level, available when you create or edit a routine that runs in the cloud. The setup script box in cloud environment settings gained a Bash editor, which provides colors, line numbers and a Copy button.